**Q: Our gateway vendor won't support Auto mode verdicts in time for the February 2027 cutoff. What should we do in Claude Desktop?**

If your LLM gateway or model provider can't return verdicts (the provider's per-action decisions) by the time Claude Code's built-in safety check ends on February 16, 2027, turn off **Allow Auto mode**, the `autoModeEnabled` setting. That takes Auto mode out of both tabs in Claude Desktop. Should turns in the Claude tab still fail in **Manual** mode afterward, also turn off **Server-side Auto mode checks** (`inferenceGatewayAutoModeServerChecks`). Neither change applies until each user quits Claude Desktop and opens it again.